Dmitri, a solutions architect, is sketching a support integration for a hotel group on a whiteboard and wants a sound order of operations from a session's start to its finish.

The Zoom plugin for Claude, in anthropics/knowledge-work-plugins, gives a five-step core architecture for Zoom Contact Center integrations in its Contact Center Integration guide:

1. Initialize context and identity.
2. Start the channel service, which can be chat, video, ZVA, or scheduled callback.
3. Handle engagement events and context switches.
4. Persist workflow state scoped to the engagement.
5. End and clean up the channel services.

Dmitri draws one box per step. His first draft had stopped at saving state, so he adds the fifth box: the guide treats ending and cleaning up channel services as part of the architecture.